**Q: Can I stop Claude Code from sending an effort level, so the API's own default is used?**

Yes. Export `CLAUDE_CODE_EFFORT_LEVEL` with the value `auto` in your shell, then start `claude` from that shell:

```bash
export CLAUDE_CODE_EFFORT_LEVEL=auto
```

The value `unset` does exactly the same thing. When Claude Code sends no effort level to a model that supports effort, the API's default applies in place of Claude Code's default.

While none is being sent, the session header and footer show no level. To verify, run `/effort status` at the Claude Code prompt and look for `Effort level: auto`. If it reads `Effort level: auto (currently <level>)`, a level is still going out, and you need to lift any cap on your effort level.